A product marketer notices that the assistant in her team's Slack sometimes answers questions nobody addressed to it, yet stays silent on others, and she wants to know the pattern. The assistant is Claude Tag, which is Claude working in Slack on Team and Enterprise plans, and whether it replies without an @mention depends on where the message sits. In a one-to-one direct message it replies, provided direct messages are enabled. In a thread it has already joined, it keeps replying until someone quiets that thread. For a top-level message in a channel, or in a group DM that includes Claude, it replies only sometimes, when it judges it can answer the question or pick up the task. Wherever Claude Tag is on, a mention guarantees a reply, so she should tag @Claude when she needs one.